**An old editor on a lab computer**

A university research assistant, Kenji, uses a shared lab workstation where VS Code hasn't been touched in a long time. After he installs Claude Code in it, no Claude icon shows at the top right of the editor or in the Activity Bar on the left, even with a file open.

The editor's own version is one thing to check when the Claude Code VS Code extension's icon isn't visible. Kenji should open VS Code's **About** dialog and confirm that the version is 1.94.0 or later. That number refers to VS Code itself, which is why he reads it in the **About** dialog.

If the dialog shows 1.94.0 or newer, he can continue with the other checks: Restricted Mode, where the extension doesn't work, and conflicts with other AI extensions.